Dominant purpose, reasonable contemplation, common-interest scope, and waiver by later sharing are four subjective tests that can decide whether a document on a privilege log stays protected. When an entry turns on any of them, the document's privilege designation is to remain in place, with a ⚠️ flag added for the attorney. That instruction to Claude comes from privilege-log-review, a skill in the litigation-legal plugin of Anthropic's claude-for-legal GitHub repository, which reasons that under-designation waives while over-designation is correctable.